**Three models in my `fallbacks` list, and I've confirmed that two are permitted for Claude Opus 5.6. Good enough?**

Not yet. When a Claude Opus 5.6 request uses fallback models, a beta feature, every model named in `fallbacks` must be a permitted fallback model. One entry that isn't permitted breaks the rule, and the Messages API request can return a 400 error.

Check the third model against the permitted fallback models for Claude Opus 5.6, and remove or replace it if it isn't among them. The field is spelled `Fallbacks` in C# and Go. This rule applies whichever model you migrate from, so review any list that you carried over before switching the model ID to `claude-opus-5-6`.